**Checking my understanding: once I set `gateway_auth_source=entra` in the Claude Office add-in manifest, I can leave out `gateway_auth_header`, right?**

Correct. That setting, which makes the add-in use the user's Entra access token as its gateway credential, implies `gateway_auth_header=authorization`, so the key can be omitted. Leave `gateway_token` out as well: if it is set alongside, it is ignored and the script prints a warning.

Other keys become mandatory. `gateway_auth_source=entra` requires `entra_scope`, the scope for which the access token is requested, and therefore also `graph_client_id` (your own Entra app's client ID) and `entra_sso=1`. The `build-manifest.mjs` script in the `claude-for-msft-365-install` plugin enforces this requirement.